The work queue of a self-hosted Claude Managed Agents environment can yield items that are not sessions, which raises the question of whether a webhook-driven drain loop must filter them by `work.data.type`. It does not have to. Filtering already happens inside the worker, where anything other than a session item is ignored and force-stopped. The method responsible is `handle_item` (its Python SDK name), so the loop can call it on every claimed item unconditionally.